**Two tests around one revocation**

An old token held by Claude Code's self-hosted Agent Proxy is revoked only after its replacement has passed a test. Save the replacement with the method used originally and confirm that the proxy has picked it up. Then have a new session on one of your runners call an authenticated read-only path with `curl`, where a 200 means the token works. After revoking the previous token, test again. This sequence is how you rotate the token behind a secret reference, a claude.ai credential that contains only `secret:<id>`.